`Plant setup: <company>` and `Plant rates: <company>` are two of the private memory pages of the Claude for Manufacturing plugin. The setup page holds the `## Plant context` block and contains no rate values, which is why it can be shared with teammates. The plugin's script enforces this: the `render` command of `plant_setup.py` refuses a rate value in the setup file. The rates page holds the `## Plant rates` block, recording each rate's value, its state, who gave it and when. Its readable view shows states only, and the page stays private.